**Q: As an admin, I assume Claude Code's auto mode is already switched on in the Claude desktop app and I need to go disable it. Correct?**

It's the reverse. Per Anthropic's March 2026 guidance for admins, auto mode is disabled by default on the Claude desktop app. If you want it available there, toggle it on using Organization Settings -> Claude Code. Auto mode is the Claude Code permissions mode in which Claude makes permission decisions on the user's behalf while safeguards monitor actions before they run. Disabling is something admins do for the CLI and the VS Code extension, by setting `"disableAutoMode": "disable"` in managed settings.